**Rewriting a Python Claude worker in TypeScript, with a Ruby app next in line**

*Which streaming method names carry over and which change? Also, is Python streaming sync only?*

The call that opens a Messages API stream is `.stream()` in all three Anthropic SDKs: Python, TypeScript and Ruby. What changes is the helper that returns the complete `Message` once the events are collected:

- Python: `stream.get_final_message()`
- TypeScript: `stream.finalMessage()`
- Ruby: `stream.accumulated_message`

On your second question, Python is not limited to sync. Its SDK allows both sync and async streams. The Python and TypeScript SDKs each offer multiple ways of streaming, so `.stream()` plus the final-message helper is one option among several in those two languages.